# How the Three Statements Tie Together in the 3-statement-model Skill

Anthropic's `anthropics/financial-services` repository on GitHub includes an agent plugin called model-builder, and one of that plugin's skills is 3-statement-model. The skill carries a reference file, `formulas.md`, whose opening instruction to Claude is to use the formulas it lists unless the user specifies otherwise. A three-statement model joins the income statement (IS), the balance sheet (BS) and the cash flow statement (CF), and the file starts with the linkages that hold them together.

The balance sheet follows the identity Assets = Liabilities + Equity. Net income from the income statement is the first line of cash flow from operations (CFO). The period's change in cash is the sum of CFO, cash from investing (CFI) and cash from financing (CFF). Two tie-outs follow: ending cash on the cash flow statement equals the cash asset on the balance sheet, and monthly closing cash equals annual closing cash.

Equity has its own links. Any change in Common Stock/APIC (additional paid-in capital) on the balance sheet equals the equity issuance shown in CFF. Equity raised in Year 0 becomes beginning equity in Year 1.

Retained earnings appear in two forms. The linkage summary gives the short version:

```
Retained Earnings:    Prior RE + Net Income - Dividends = Ending RE
```

The dedicated schedule adds one more term, stock-based compensation (SBC):

```
Beginning Retained Earnings
+ Net Income (from IS)
+ Stock-Based Compensation (SBC) (from IS)
- Dividends
= Ending Retained Earnings
```

The difference between the two is the SBC add-back, which only the full schedule includes.